Getting a precise type such as `{ name: string; demo_requested: boolean } | null` for Claude's parsed structured output takes no separate interface in the TypeScript SDK. TypeScript derives the type of `response.parsed_output` from the JSON schema itself, and the value may be null. The inference happens when the schema given to `jsonSchemaOutputFormat()` in a `client.messages.parse()` call is declared with `as const`.

```typescript
output_config: {
  format: jsonSchemaOutputFormat({
    type: "object",
    properties: {
      name: { type: "string" },
      demo_requested: { type: "boolean" }
    },
    required: ["name", "demo_requested"],
    additionalProperties: false
  } as const)
}
```